**Bulk Edit Listings for Etsy: What the Plugin Contains**

Bulk Edit Listings for Etsy is a plugin in the Claude marketplace, made for people who sell on Etsy. Its subject is the bulk edit, a single change applied to many listings at once. The plugin changes prices, adds tags, sets a listing's category, colour or occasion, and switches the shipping profile. Three features surround those edits. The seller sees every listing before and after the change, can schedule the change, and can undo edits.

The package has two kinds of parts. One is a connector named Makebox, which connects to mcp.makebox.ai. The other is a set of six skills, each covering one job a seller may ask for:

1. bulk-edit-attributes
2. bulk-edit-prices
3. bulk-edit-tags
4. change-shipping-profile
5. schedule-bulk-edit
6. undo-bulk-edit

These six names fall into two groups. The first four alter what a listing holds: its attributes, its price, its tags and its shipping profile. The last two act on the edit itself, since schedule-bulk-edit decides when a change goes live and undo-bulk-edit reverses a change already made. Read side by side, the skill names match the plugin's summary almost item for item, from changing prices through to undoing edits.